`ListAgents` and `GetAgent` are the two IAM actions that provide read access to agents on Claude Platform on AWS. `ListAgents` authorizes the collection route, while `GetAgent` authorizes two routes, one for a single agent and one for that agent's versions:

```text
ListAgents  GET /v1/agents
GetAgent    GET /v1/agents/{id}
GetAgent    GET /v1/agents/{id}/versions
```

Both belong to the `aws-external-anthropic` namespace.